**Handover memo: the internal status tool and its IAM actions**

You are taking over the tool that shows our activity on Claude Platform on AWS. It has three tabs. Each calls different routes, and each route needs an AWS IAM action from the `aws-external-anthropic` namespace.

**Agents tab.** It reads Claude Managed Agents resources. `ListAgents` serves `GET /v1/agents`, and `GetAgent` serves `GET /v1/agents/{id}` along with `GET /v1/agents/{id}/versions`. Sessions come from `ListSessions` (`GET /v1/sessions`) and `GetSession` (`GET /v1/sessions/{id}`).

**Users tab.** Its single button calls `POST /v1/user_profiles/{id}/enrollment_url`, which requires `CreateUserProfileEnrollmentUrl`. The tool never creates or edits profiles, so it lacks `CreateUserProfile` and `UpdateUserProfile`, and the button works without them.

**Compliance tab.** It reads the `/v1/compliance/` routes:

| Route | Action |
| --- | --- |
| `GET /v1/compliance/activities` | `ListComplianceActivities` |
| `GET /v1/compliance/review/cases` | `RevealAccountComplianceReviewCases` |
| `GET /v1/compliance/review/cases/{id}` | `RevealAccountComplianceReviewCases` |
| `GET /v1/compliance/review/notices` | `RevealAccountComplianceReviewNotices` |
| `GET /v1/compliance/review/items/{id}` | `RevealAccountComplianceReviewItem` |

One action opens both the case list and the case detail. Replying through `POST /v1/compliance/review/cases/{id}/respond` would need `RespondToAccountComplianceReviewCase`, which the tool does not hold.

**Finding the calls in CloudTrail.** CloudTrail labels high-volume data-plane operations as Data events and control-plane operations as Management events. The first two tabs produce Data events, as do calls to `/v1/messages`, batches, `/v1/models`, `/v1/files` and `/v1/skills`. The compliance tab produces Management events, the class that also holds the workspace, external key and telemetry destination routes under `/v1/organizations/`.